Hundreds of small businesses use a marketing-copy platform whose backend sends all their prompts to the Claude API through one organization. The founder worries that one client's misuse could bring consequences for everyone's service.

User profiles address this. A profile, created through `/v1/user_profiles`, represents one end customer, and requests sent with its ID are attributed to that customer. A safety enforcement action can then apply to that customer instead of the whole organization. The feature is meant for code that serves end customers, such as a platform, a gateway or resold API access.

The backend registers each business once with `POST /v1/user_profiles`, then sends the returned `uprof_` ID in the `anthropic-user-profile-id` header on each of that business's requests. Requests sent with no profile aren't attributed to any customer.